A school-timetable builder on Claude Sonnet 4.6 has to juggle room clashes and teacher availability. The developer expected to see reasoning in the responses and finds none. The request sends messages and a token cap, with nothing about thinking.

That result follows from the Claude API default. Leaving out the `thinking` parameter turns thinking on only for Claude 5 and later models and Claude Mythos Preview. Every other model, Claude Sonnet 4.6 included, runs with thinking off. To get reasoning here, request adaptive thinking, the mode in which Claude chooses when and how much to think, available from Claude 4.6 onward:

```text
thinking: {type: "adaptive"}
```

Going the other way needs a check too. Whether a model allows thinking to be switched off, and at which effort levels, varies by model, so confirm it for each model the product uses.